Content ordering in the messages array is one of the details covered by Anthropic's May 13, 2026 guide "Best practices for computer and browser use with Claude". The guide, which applies to the Claude 4.6 family (Opus 4.6, Sonnet 4.6, Haiku 4.5) and Opus 4.7, recommends placing the text instruction before the screenshot. Its reasoning is that the model then knows what it is looking for while it processes the image, which improves click accuracy.

```python
# RECOMMENDED — text instruction first, then screenshot:
content = [
    {"type": "text", "text": "Click on the Submit button"},
    {"type": "image", "source": {"type": "base64", "media_type": "image/png", "data": screenshot_b64}},
]
```